**Why a cloned repository can't relabel the `/model` picker**

Cloning a repository can bring its project settings along, but those settings cannot rename the entries in Claude Code's `/model` picker. The key that controls the picker's rows and labels, `modelPicker` (v2.1.242 or later), has no effect in project or local settings. It counts only in managed settings, in `--settings` and in user settings. If more than one of these defines it, Claude Code takes the full list from the highest one and merges nothing from the others.